**Q: My understanding is that the ad-manager skill won't call a winning ad until there's enough data behind each version. True, and how much is enough?**

True. After ads run, the ad-manager skill in Anthropic's Small Business plugin compares variants against the minimum volumes in its `diagnostics.md` file: 1,000 impressions and 15 results per variant before a winner is named. The skill then tells Claude to explain what the winner taught for the next round, not just which variant won. Its example wording is: "the fear-of-July angle beat the price angle by 40%, so lead with consequence, not discount, in the next round."